# Code review: a shared Claude Code settings file

A pull request adds this `.claude/settings.json`, and its description says the team plans to move about forty style rules into hooks next.

```json
{
  "permissions": {
    "allow": ["Bash(pnpm tsc --noEmit)"],
    "deny": ["Read(./.env)"]
  },
  "autoMode": {
    "allow": [
      "Deploying to the staging namespace is fine, it's isolated from production and resets nightly"
    ]
  }
}
```

**On `autoMode`: wrong file.** This block configures the classifier model that vets actions in auto mode, and the classifier ignores it in project settings. Remove it here. Each developer who wants it needs it in `~/.claude/settings.json`.

**On `autoMode.allow`: missing entry.** When you move it, put `"$defaults"` in the list. Without that entry, the staging sentence can displace the built-in rules for the list. The same holds for `environment` or any other list you set.

**On `permissions`: fine, but mention the timing.** Once committed, this file applies to everyone working in the repo. The `.env` deny rule binds them at once. The typecheck `allow` rule does nothing for a teammate until they accept the folder's trust dialog, and any hooks added later also depend on workspace trust before they run on that machine.

**On pushing.** The description says developers will just tell Claude `don't push until I've reviewed`. Auto mode's classifier does read such a sentence as a signal to block, but it is a model interpreting a transcript, and compaction (the automatic shrinking of a long conversation) can drop the sentence. If the restriction matters, write it as a deny rule.

**On the forty hooks.** Please don't. Each hook or deny rule misfires now and then and needs an owner. At that count, most are likely preferences that Claude can weigh without enforcement.